**JSON objects are unordered, so key order can't matter to the Claude API. Why am I seeing `resumption_request_changed` when my tool definitions hold the same values?**

Key order does matter here. In the Resumable Messages beta (header `resumption-2026-10-08`), a resuming request, meaning the one that continues a stopped turn with a resumption token, has to keep the JSON keys in `tools` and `output_config` in their original order. Identical values in a different key order can produce `resumption_request_changed`.

The reordering may not come from your own code, since some JSON libraries and databases reorder keys. Compare the serialized `tools` and `output_config` of the first request with those of the resuming request, and check each library or storage step that the two fields pass through.